**Seeing `vlt_01ABC...` in your logs: which Java call produced it?**

A printed value like `vlt_01ABC...` is the ID of a vault, where Claude Managed Agents (beta) keeps credentials for MCP servers. It comes from `id()` on a vault object. In the Anthropic Java SDK that object is returned by `client.beta().vaults().create(...)`, whose request is a `VaultCreateParams` with a display name and metadata.

```java
var params = VaultCreateParams.builder()
    .displayName("Alice")
    .metadata(VaultCreateParams.Metadata.builder()
        .putAdditionalProperty("external_user_id", JsonValue.from("usr_abc123"))
        .build())
    .build();
var vault = client.beta().vaults().create(params);
System.out.println(vault.id());
```